# Worked example: one plugin release on the Activity Feed

A Claude Enterprise organization publishes a plugin with the Plugins API and watches the Compliance API Activity Feed, the event record where the API's writes appear. Content scanning is on.

**Monday, first upload.** The pipeline calls `POST /v1/organizations/plugins`. Creating a plugin by upload emits `claude_plugin_created`, and storing a version emits `claude_plugin_version_created`. The write is attributed to the API key as an `api_actor` that carries its `apikey_` ID. That same actor appears in `created_by` on the plugin and the version. An upload in claude.ai or an accepted request to publish would also emit `claude_plugin_created`. A Git synchronization would emit only `claude_plugin_version_created`, attributed to a `system_actor`.

**Tuesday, second version.** The call to `POST /v1/organizations/plugins/{plugin_id}/versions` uploads to an existing plugin, which is what `claude_plugin_updated` records.

**Tuesday, promotion attempted early.** The version's `content_scan` still reads `processing`, and the request gets `409` with `scan_pending`. The pipeline waits. When the scan ends with `status: completed`, the feed gets `claude_plugin_security_scan_completed`. This event fires whatever the `assessment` is, so it does not prove that the version passed. A blocked version returns `400` with `scan_failed` and cannot be served. A scan that ends `errored` emits no event, so a pipeline waiting only on the feed would miss it. The event's `plugin_version` is not a version ID, and no field of a plugin version corresponds to it.

**Wednesday, promotion.** The served version, meaning the one members receive, changes, and `claude_plugin_served_version_updated` is emitted. Repeating a write that changes no field or setting records nothing.

**Retirement.** Deleting the plugin on its own, through the API or in claude.ai, emits `claude_plugin_deleted`.